**Q: We have two Microsoft 365 entries in our config. Is adding the label block list to one of them enough?**

Not if the other entry can also reach your tenant. In Claude Desktop on 3P (third-party), `sensitivityLabels` is set on a `managedMcpServers` entry whose `server` is `microsoft365`, and it lists the Purview labels whose files and email the connector blocks. To use it, the entry's `tenantId` must be your Microsoft Entra tenant's GUID. Any other Microsoft 365 entry that can reach the same tenant should get that GUID and the same label list too. If you don't need the second entry, remove it instead.